**What to save after setup finishes**

A climbing gym's app suggests training plans through Claude. Its developer copied a two-step example straight into the function behind the "new plan" button, so every tap defines the coach again before starting work. Agents in Claude Managed Agents are persistent: an agent is created once and then referenced by ID.

The fix splits the Python code in two. A setup step calls `client.beta.agents.create` and stores the returned `agent.id`. The button handler only opens a session, which is a single run, using that stored value:

```python
import anthropic

client = anthropic.Anthropic()

def start_plan(stored_agent_id, stored_environment_id):
    return client.beta.sessions.create(
        agent=stored_agent_id,
        environment_id=stored_environment_id,
        async_tools={"type": "enabled"},
    )
```

The same ID goes into every later `sessions.create` call. In production, `agents.create` belongs in setup and never in the request path.